A shell-tool author restores a saved environment before every user command, so what runs is a longer assembled line. His reports of blocked actions show that assembled line, when users expect to see what they typed.

The Anthropic Sandbox Runtime handles this with `commandText`. When the string executed through `wrapWithSandbox` differs from the command the invocation represents, as with an assembled `source <snapshot> && eval '<cmd>'`, the caller should pass the represented command alongside `commandId`, the per-invocation key for violations:

```typescript
const wrapped = await SandboxManager.wrapWithSandbox(
  assembledCommand, // what actually runs
  undefined,
  undefined,
  undefined,
  { commandId: invocationId, commandText: rawCommand },
)
```

`commandText` has two uses. It is what `ignoreViolations` command patterns, which suppress violations, match against. It is also what each violation reports as its `command`.